Continuation code in an archive-cataloguing agent had always resent the paused reply and carried on. After the team enabled another beta on those same requests, the resend began returning 400 errors.

The agent uses the advisor tool on Claude's Messages API (beta header `advisor-tool-2026-03-01`), which lets an executor model consult an advisor model. A response can stop with `stop_reason: "pause_turn"` while that consultation is pending. Ordinarily the application appends the assistant message unchanged and sends the request again with the same tool.

The newly enabled beta was Resumable Messages, which changes the procedure. A request that enables it continues a `pause_turn` response with that response's resumption token, and a continuation that enables Resumable Messages without a token can return a 400 error. The team should pass the token on each continuation. With token resumption, `max_uses` limits each request rather than the whole turn, so the turn can exceed that number of calls.